The increase request resource, `/v1/organizations/spend_limit_increase_requests`, is one of two resources in the Spend Limits API for Claude Enterprise organizations. Its four endpoints list requests, retrieve a single request, approve one and deny one. None of them creates a request. A spend limit increase request comes into being only when a member clicks **Request more usage** in claude.ai. It begins with the status `pending`, meaning it awaits admin action, and the API is where admins review and resolve it.